A 400 and a 404 point to different mistakes when choosing which organization's Plugin installation settings to read in Anthropic's Plugins API for Claude Enterprise. The 400 signals a format problem: the identifier is not a UUID and is not prefixed `org_`. The 404 covers an organization outside the children of the key's parent, one where the Plugins API is unavailable, and a different organization named by a key allowed only its own. These responses concern the `organization_id` parameter of `GET /v1/organizations/plugins/{plugin_id}/installation_settings`.